Either 65% or 75% can be cited for how much of Dollar Shave Club's support ticket load was automated, and both numbers come from a single document. The lower one appears in an opening list of outcomes, and the higher one appears in the passage on results across industries. That document is Anthropic's customer case study of Kodif, whose support agents run on Claude in Amazon Bedrock.